The deploy-rollout triage reference in Anthropic's On-Call Kit, a fictional worked example, opens with five symptoms. The first is a stuck deploy, where the pipeline says "in progress" far past the usual window. The second is a post-deploy regression, where error rate or latency moved right after a rollout. Third comes deploy-notification silence: the deploys feed is quiet while changes land, or deploys stopped and nobody was told. Fourth is config that "reverted itself", meaning a manual fix vanished within hours. The last is a misbehaving rollout ramp, where canary looks fine but the full ramp doesn't, or the ramp stalled between steps.